**Q: If all of a lesson's printables are on one Design canvas, how would a teacher export only the Group B worksheet from what `k12-lesson-differentiation` builds?**

The canvas is organized for that. Anthropic's `k12-lesson-differentiation` skill has Claude give each document its own canvas page with a plain name, such as "Teacher plan", "Group A worksheet", "Group B worksheet" or "Group C worksheet". All of a document's artboards, each of which is one printed sheet, stay on that document's canvas page. Exporting one page's artboards therefore gives exactly that document, so exporting the artboards on "Group B worksheet" yields that worksheet alone. The skill also has the canvas open on the first document's page.